**Removing a budget versus raising it**

Budget removal and a budget increase both resume workflow runs that a Claude Managed Agents session's budget paused (beta; a workflow run is one execution of a program the agent wrote). They differ in one case: if the session's usage includes a model with no list price, only removal resumes the runs. Neither change resumes a run that an interrupt also paused. For those runs, raise or remove the budget first, then send a `user.message` asking the agent to continue them.